**The `event_delta` branch of a Python preview loop**

`event_delta` carries one fragment of text for an `agent.message` that is still being generated in Claude Managed Agents (beta). The Python branch looks up the stored snapshot with `previews.get(event.event_id)`, hands it and the event to the helper `accumulate_managed_agents_event`, and writes a non-`None` result back under the same key. Joining `block.text` across `preview.content` gives the text so far, which is a prefix of the final text and must not be treated as final.

```python
match event.type:
    case "event_delta":
        preview = accumulate_managed_agents_event(
            previews.get(event.event_id), event
        )
        if preview is not None:
            previews[event.event_id] = preview
            text = "".join(block.text for block in preview.content)
```